Submissions to a short-film festival are screened for eligibility by a Claude API agent that looks up runtimes, premiere dates and category rules as it goes. The developer has sketched a cheaper design, gathering those facts first and sending one request per film, and wants evidence before rebuilding anything.

The Anthropic cookbook's worked example tried this pattern. It pre-fetched a tool loop's inputs and flattened the loop into one request suitable for batch processing, which is needed because batch requests are single-shot and allow no mid-batch tool loop. Cost dropped to roughly half that of the interactive configuration. The flattened run also held its pass rate less firmly, since flattening changes how the model reasons.

Those results are directional, not a guarantee for film screening. The developer runs both designs on past submissions with known outcomes and reads cost and pass rate together.